**Dictation and data processor examples in Anthropic's Privacy Policy**

Dictation is one of the varied ways to interact with Claude, and Anthropic reworded its Privacy Policy to better reflect that variety. In the same revision, it supplied more relevant examples of when it handles personal data on behalf of commercial users in the role of data processor. Both wording changes belonged to the Privacy Policy update that took effect on December 17, 2024.